**An agent needs a host that nobody listed**

With the egress gateway on, a self-hosted Claude Managed Agents sandbox can reach only the hosts that the operator allowed. Granting one more starts with an entry in `egress.allowed_hostnames` on the server, and the edit has to be applied afterward: `docker compose up -d` does it on Docker Compose, and on Kubernetes the steps for applying a settings file change do it. A request to a host that isn't on the list is refused by the gateway with a `403` error.